**What gets printed and what ends the loop**

Three kinds of output appear in the terminal during a turn with the Python reference client for Claude Managed Agents async tools: the `text` blocks of each `agent.message`, the `event.error.message` of a `session.error`, and the `type` of an idle event's `stop_details`, reported as an early stop (a refusal, for example). An error alone doesn't finish the turn, since scripts that the agent wrote to call its tools can remain open. Exactly two events do: a `session.status_idle` whose `stop_reason.type` is anything except `requires_action`, and `session.status_terminated`.